Keep the token you sent until the resumed stream succeeds. In the Claude Messages API, a streaming request that picks up an earlier response by sending a resumption token may fail in turn. Recovery then consists of repeating that very request, carrying the identical token. This step applies to requests that enable the beta feature issuing those tokens, which is called Resumable Messages.